An engineer leaves the company on Friday, and Marcus in IT disables her account in the corporate identity provider (IdP). He wants to know how long Claude Code on her laptop can keep working, since it is signed in to the company's Claude apps gateway through `/login`.

Developers who use the gateway hold short-lived bearer tokens issued after SSO sign-in, and the upstream API key or cloud credential stays in the company's infrastructure. Deprovisioning therefore runs through the IdP. If the IdP refuses the disabled user's next refresh, her session expires within `ttl_hours`.

Two points follow for Marcus. The cutoff isn't immediate, because the session can last until `ttl_hours` runs out, and it depends on the IdP refusing the refresh. To force sessions out on the server side, the Claude apps gateway's mechanism is JWT secret rotation.